Identity for all the linked organizations of a Claude Enterprise customer is centralized in one organization that runs no workloads of its own. This is the parent organization, and it does not show up in Claude Console at all. Nothing is misconfigured when someone creating an Admin API key for the Compliance API can't find it there, because the organizations on display are just the Claude Console organizations linked under that parent.